Kenji's warehouse agent executes each tool call as soon as its streamed block closes. One night the JSON parser threw an error on arguments that ended halfway through.

A closed block is not always a finished one. In the beta Claude Messages API, the `content_block_stop` stream event has an optional boolean, `incomplete`. It is `true` when the block is left out of `content` because the response stopped, or a fallback model took over, before the block was complete. A `fallback` block that follows carries the same `index`. The value is `false` when the block is in `content`.

Kenji must check the flag first. An incomplete `tool_use` block must not be run, and the input of an incomplete `tool_use`, `server_tool_use` or `mcp_tool_use` block must not be parsed.

```python
if event["type"] == "content_block_stop" and event.get("incomplete"):
    pending.pop(event["index"], None)
```